Concluding that an agent produced nothing, based on one empty file listing, can be a mistake in Claude Managed Agents (beta). Roughly 1-3 seconds separate the `session.status_idle` event from the moment output files appear in `files.list`, a delay caused by indexing. One or two more attempts are the remedy. This TypeScript loop allows two retries:

```typescript
import { setTimeout as sleep } from "node:timers/promises";

const params = { scope_id: session.id, betas: ["managed-agents-2026-04-01"] };
let files = await client.beta.files.list(params);
for (let i = 0; i < 2 && files.data.length === 0; i++) {
  await sleep(1000);
  files = await client.beta.files.list(params);
}
```